**Q: When the Glean plugin for Claude names someone as an expert, does that come from what they've actually worked on? That's my understanding, but I'd like to confirm it.**

Your understanding is correct for the `find-expert` skill. It finds subject matter experts by combining real expertise signals, which are traces of work a person has done. Three kinds are combined: code contributions, document authorship, and meeting or discussion activity. The subject can be a topic, a technology or an internal system, so the skill fits a question about who knows a particular technology as well as one about who understands a system your company built.